Claude 2, Claude 2.1 and Claude Sonnet 3 moved through deprecation as a group. Anthropic notified developers using them on January 21, 2025 that retirement was coming, and retired all three on July 21, 2025. Their model IDs were `claude-2.0`, `claude-2.1` and `claude-3-sonnet-20240229` respectively. A deprecated model still functions but is no longer recommended, whereas a retired one is unavailable and fails every request. The dates describe Anthropic-operated platforms, including the Claude API, and partner-operated platforms may have used different ones.